**Q: I'm loading our effective organization settings from the Compliance API into a table. Are they keyed by name, so that I can just look one up, or do I have to loop over something?**

You loop. In the response of the Get effective organization settings endpoint (`GET /v1/compliance/organizations/{organization_id}/settings`), `settings` is an array of objects, and each object carries a `name`, a `value` and a `type`:

```json
"settings": [
  {
    "name": "access_transparency_enabled",
    "value": true,
    "type": "boolean"
  }
]
```

To find one setting, match on `name`, and check `type` to know how to read `value`. Values are not always booleans: the `default_model` setting has an object as its value, and `model_access` has an array of objects. Expect gaps too, because settings that the organization's administrators cannot change are generally omitted, apart from those that report a compliance arrangement with Anthropic.